**Decision Guide: Zoom Cobrowse Problems in the Browser and in Production**

This guide follows the Cobrowse preflight runbook from the partner-built Zoom plugin in the anthropics/knowledge-work-plugins repository.

**Does the integration work locally and fail in production?** Check HTTPS, CSP/CORS and reverse proxy pathing. Zoom Cobrowse requires HTTPS, with an exception for loopback and local development. The CSP (Content Security Policy) and CORS (cross-origin resource sharing) settings must allow Zoom domains. The runbook's general validation commands show whether the routes respond:

```bash
curl -sS -i "$COBROWSE_BASE_URL/customer"
curl -sS -i "$COBROWSE_BASE_URL/agent"
curl -sS -i "$COBROWSE_BASE_URL/api/config"
```

A passing result means that the first two requests load the customer and agent pages, and that the third returns valid JSON flags.

**Does the session drop when the page is refreshed?** Look at the reconnection window and at the browser's privacy and cookie settings. The runbook notes that third-party cookie and privacy settings can affect reconnect behavior.

**Are there warnings from a browser extension or an ad blocker?** Hold off on blaming them. The runbook's instruction is: "Do not treat extension/adblock warnings as root cause until API/session checks fail."

In summary, a production-only failure leads to HTTPS, CSP/CORS and the reverse proxy; a drop on refresh leads to the reconnection window and cookies; and extension warnings wait until the API/session checks have been run and have failed.